How many user profiles, and with what setting? For a customer applying to Anthropic for Enterprise Frontier Safeguards (EFS) on Claude Platform, the platform uses two profiles if the customer serves Claude to customers of their own. A profile is created when the customer has none, with the value `application`. That value goes in `access_type`, written `AccessType` in C# and Go, `accessType` in Java and PHP, and `--access-type` in the CLI.